**Plan by plan: default settings for Claude's code execution and file creation**

Code execution and file creation lets Claude run code in a conversation to produce files. The questions below compare how it arrives on each Claude plan.

**Who can use it, and where?** Every Claude user can. The Free, Pro, Max, Ultra, Team and Enterprise plans all include it, across the web, Claude Desktop and Claude Mobile.

**Is it on from the start?** Yes. It is enabled by default on Free, Pro, Max and Ultra plans, for Team plan organizations, and for new Enterprise plan organizations.

**Does Claude have network access by default?** That differs by plan.

- On Free, Pro, Max and Ultra, network access is enabled so that Claude can install packages from approved sources.
- On Team, Allow network egress (the outbound network setting) is toggled on, with access to package managers only.
- For new Enterprise organizations, Allow network egress is toggled off.

**Who can change the defaults on a Team plan?** Organization owners can. In Organization settings > Capabilities they can disable the feature for the organization, or change or disable its network access.

**What can an Enterprise owner adjust?** Also in Organization settings > Capabilities, an Enterprise owner can turn the feature off with the Code execution and file creation toggle and can enable network access. Owners can configure network access controls too, including domain whitelisting, which means listing the specific domains Claude may reach.